To keep configuration minimal, the builder of a locksmith trade-school quiz generator wrote one line and expected every refused prompt to be retried:

```json
"fallbacks": "default"
```

Some prompts still end in refusals. The line belongs to server-side fallback, a Claude API beta (header `server-side-fallback-2026-07-01`) that retries a refused request on another model. Reading `stop_details` and `usage.iterations` helps separate two causes.

First, server-side fallback never retries some excluded refusal categories, so requests in those categories stay refusals. Second, with `"default"`, the refusal's category might have no recommended model that the developer can access. For that case, if the requested model (here `claude-fable-5-1`) has permitted fallback models, the developer can try naming them in a `fallbacks` list in place of `"default"`. Retrieving the model with the beta shows them in `allowed_fallback_models`.